**Question: A worker agent's report mentions a tool call that errored, yet my event log has no trace of it. Where did it go?**

If the tool uses the `auto` permission and the server denied the call, it's on the worker's own thread stream. Claude Managed Agents (beta) multiagent sessions cross-post a subagent's request to the primary thread when your client has to respond: a call paused for approval, or a custom tool awaiting its result. A call denied under `auto` is not cross-posted. Its event and the error tool result show up only on that subagent's thread stream, so a logger attached to the session stream misses them.

The denial also doesn't stop the subagent. It keeps running, which is how it could still deliver a report.